Two things in the `tunnel-client` log decide whether the move of a Claude Enterprise MCP tunnel to a second Compose project can proceed. The text `relay authenticated` must appear, and an `at capacity` line must be absent. The following command brings up the new project, whose name is stored in `NEW`, waits 5 seconds and prints that log:

```bash
docker compose -p "${NEW:?}" up -d && sleep 5 && docker compose -p "$NEW" logs tunnel-client
```

In the no-gap Docker Compose change this is the third step, "Start the new tunnel client", which comes after the new proxy has started.